`claude_plugin_downloaded`, an activity in the Claude Compliance API feed at `GET /v1/compliance/activities`, does not cover every fetch of a plugin. Re-syncs are not recorded, and neither are fetches that only display the plugin's files in the browser. A plugin that the member enabled in Claude shows up on the feed under a different type, `claude_plugin_enabled`, and when a client later delivers that plugin through its background sync, the delivery is not recorded again.